`webhook-id` and `eventId` are separate identifiers in the Model Context Protocol (MCP) Events extension (SEP-3415, created 2026-10-05). `webhook-id` is transport-level: it identifies one delivered message and lets receivers discard retries. `eventId` is application-level: it identifies the upstream event. They stay distinct because one upstream event can match several subscriptions that deliver to the same receiver. If `webhook-id` reused the `eventId`, a receiver deduplicating on `webhook-id` would accept the first delivery and silently drop the others.